# Triage by failure signal: sorting Claude Opus 5.6 migration bugs

When Messages API code is pointed at Claude Opus 5.6 (`claude-opus-5-6`), thinking-related problems surface in three places. Knowing where a fault appeared narrows the cause.

**The API rejects the request with a 400 error.** Look at the `thinking` field first. Code written for Claude Sonnet 5.5 may send `{"type": "between_tools"}`, and code written for Claude Opus 4.6, 4.5 or 4.1 may send `{"type": "enabled", "budget_tokens": N}`. Claude Opus 5.6 accepts neither. The replacement for both is adaptive thinking plus an effort level in `output_config.effort`, the setting that governs how much the model thinks. If the 400 arrives midway through a tool loop, inspect the assistant message that accompanies the tool results. It has to match what Claude Opus 5.6 returned, empty blocks included. Thinking blocks that were edited, reordered or partly dropped are rejected.

**The API succeeds and your own code breaks.** Search for reads by position. An expression like `content[0].text` assumes that text comes first, and so does a stream handler that takes the opening block as text. On Claude Opus 5.6 the first block can be a `thinking` block, so both need to check each block's `type`.

**Nothing fails, but the screen shows less.** No error marks this case. Claude Opus 5, 4.8, 4.7, 4.6, 4.5, 4.1 and Claude Sonnet 5 place all text between tool calls in `text` blocks, and Claude Sonnet 5.5 with `between_tools` supplies a summary in each progress update. Claude Opus 5.6 hides longer text between tool calls by default, so an interface built on those behaviors might stop showing it. Setting the `display` field of `thinking` brings summaries back.